The Zoom plugin's video-sdk iOS versioning reference, a file in the anthropics/knowledge-work-plugins repository, opens its compatibility notes with advice on version alignment: "Keep iOS SDK and backend token claims aligned to same release train." The iOS SDK here is the Zoom Video SDK for iOS. Token claims are the fields carried inside the tokens on the backend side, and a release train is one line of related releases. The advice treats the SDK and those claims as two parts that should follow the same line.